Retried requests should wait with jittered backoff, and each retry should be counted so that none disappears silently. Any runner used to hill-climb a Claude-powered app against a fixed eval (the `/claude-api hillclimb` workflow) is held to this before round 1, along with verifying the serving model through the `model` field of the response. If you wrote or supplied the runner yourself, test both points. The runner that already asserts both by default is `runner-scaffold.mjs`.